**Memo to a new teammate: how our Go service marks its Claude API prompt for caching**

Our contract-drafting service sends the same long system prompt to Claude Opus 5.6 (`claude-opus-5-6`) on every request, so we use prompt caching. You turn it on by attaching a marker, the `CacheControl` field, to a block of the request.

You will notice first that `System` is not a string in the Claude Go SDK. Its type is `[]anthropic.TextBlockParam`, and each block has its own `CacheControl`. We mark the last system block, because a marker there caches the tools and the system prompt together.

```go
System: []anthropic.TextBlockParam{{
    Text:         longSystemPrompt,
    CacheControl: anthropic.NewCacheControlEphemeralParam(),
}},
```

That helper gives the entry the default TTL (time to live) of 5 minutes. When you need an hour, replace the helper call with a struct literal:

```go
CacheControl: anthropic.CacheControlEphemeralParam{TTL: anthropic.CacheControlEphemeralTTLTTL1h},
```

Please don't "fix" the constant in review. `CacheControlEphemeralTTLTTL1h` really does spell "TTL" twice in a row.

After any change to the prompt or to the marker, check that requests are hitting the cache. The response carries two usage fields for that purpose, and we print both:

```go
fmt.Println("cache creation:", resp.Usage.CacheCreationInputTokens)
fmt.Println("cache read:", resp.Usage.CacheReadInputTokens)
```

If you add a second system block below the current one, move the marker down to it so that it stays on the final block.